Claude Managed Agents, Anthropic's suite of APIs for building and deploying cloud-hosted agents, is used by financial services firms to run agents programmatically. That statement comes from Anthropic's guide "Claude for the financial industry." The guide gives the example of a Valuation Reviewer agent handling month-end reconciliation across a multi-hour close.